`apiKeys`, `rateLimits`, `serviceAccounts` and `externalKeys` are the TypeScript SDK's names for four sub-resources of the Claude Admin API, the API for managing an Anthropic organization. They sit under `client.beta.organization` and are written in camelCase. In order, they cover API keys, organization rate limits, service accounts, and external keys for customer-managed encryption (CMEK).

```typescript
client.beta.organization.apiKeys
client.beta.organization.rateLimits
client.beta.organization.serviceAccounts
client.beta.organization.externalKeys
```